**New to MCP tunnels in Claude Enterprise. Where exactly do I declare the route to our SSO server? We run Docker Compose on one host and Helm elsewhere.**

The location depends on the deployment. With Helm, Argo CD, or `kubectl apply`, the route belongs under `gateway.config.routes` in your chart values.

Docker Compose takes two edits. First, add the route under `routes` in `config/mcp-proxy.yaml`. Here `docs` is the MCP server and `auth` is the authorization server:

```yaml
routes:
  docs: http://docs-mcp.example.corp:8080
  auth: https://sso.example.corp:8443
```

Second, add the route's name under `servers` in `config/tunnel-client.yaml`, alongside the existing entries:

```yaml
servers:
  - name: auth
```